**`SessionStoreEntry`**

`SessionStoreEntry` is the type of the transcript entries that the Claude Agent SDK passes to a `SessionStore` adapter's `append` method. It is a `{ type: string; ... }` object, and an adapter should treat it as an opaque JSON-safe value. Three rules apply: persist entries in order, return them from `load` in that same order, and make each returned entry deep-equal to the one that was appended. The TypeScript signatures are:

```typescript
append(key: SessionKey, entries: SessionStoreEntry[]): Promise<void>;
load(key: SessionKey): Promise<SessionStoreEntry[] | null>;
```